**Q: What arguments does Retriever.search take in Building with the Claude API, and what happens inside it?**

The Python `Retriever` class in that Claude Academy course, which wraps several search indexes for a hybrid RAG (retrieval-augmented generation) pipeline, defines its search method this way:

```python
def search(self, query_text: str, k: int = 1, k_rrf: int = 60):
```

`query_text` is the query string, `k` defaults to 1, and `k_rrf`, the constant for reciprocal rank fusion (RRF), defaults to 60. The method first gets results from all of the wrapped indexes. It then tracks each document's rank across those indexes and applies the RRF scoring formula, which sums 1/(constant + rank) over the rankings. Last, it returns the merged results in sorted order.